A reader researching Claude Mythos 5.1 and a reader researching Claude Fable 5.1 end up at the same document when they look for a system card, the report of Anthropic's safety evaluations and deployment decisions. The two models are documented jointly on anthropic.com. That joint publication is the system card at https://www.anthropic.com/claude-fable-5-1-mythos-5-1-system-card.